A Claude Code user may be running SingleStore locally and want to migrate from it, or may want to take SingleStore to production. Other requests in the same family are deploying to the cloud, hosting a managed SingleStore service, using SingleStore Helios and creating a Helios cluster. In the official SingleStore plugin for Claude Code, the skill intended for all of these cases is `singlestore-cloud-deploy`.